A shared API key blends the traffic of every project using it in Claude Platform's Usage and Cost Analytics API reports. Per-project spend then cannot be attributed, and neither can the savings after a cutover to a cheaper configuration. Measurement has a prerequisite: a separate API key or workspace for each project. How much optimization effort a project deserves depends on its own spend, not on the organization-wide blend.